# Design note: loading the legacy Messages usage report into a table

**Scope.** An existing dashboard ingests the Claude API's `GET /v1/organizations/usage_report/messages`, an endpoint of the legacy Usage and Cost API. Its requests group by `api_key_id`, `workspace_id`, `account_id` and `service_account_id`.

**Time columns.** The response's `data` array has one time bucket per `bucket_width` interval, ordered oldest first, with at most `limit` buckets per page. We store `starting_at` as an inclusive bound and `ending_at` as an exclusive one. Intervals without usage arrive with an empty `results` list, so the loader records them as idle periods and needs no gap filling.

**Measure columns.** Every usage item supplies `uncached_input_tokens`, `cache_read_input_tokens`, `cache_creation` (input tokens for cache creation), `output_tokens` and `server_tool_use.web_search_requests`, which is the number of web search requests.

**Identity columns are nullable**, even though we group by them:

| Column | Meaning of `null` when grouped |
|---|---|
| `api_key_id` | The request used no API key, as in the Claude Console or most Claude Managed Agents sessions |
| `workspace_id` | The default workspace |
| `account_id` | No user account made the request |
| `service_account_id` | No service account made the request |

**No foreign key on `service_account_id`.** The value can identify an Anthropic-managed service account, for instance one running Claude Managed Agents sessions, and the Service Accounts endpoints do not return such accounts. A strict join against that list would lose rows.

**Paging.** The loader continues while `has_more` is true, passing the `next_page` value as the `page` query parameter of the following request. The cursor is opaque, so it is never parsed. It is `null` when `has_more` is false, which ends the run.